**Retention of tasks after migrating Claude Desktop**

An administrator who wants to control how long tasks are kept in Claude Enterprise has a setting for it only when the organization has the HIPAA configuration applied. Under that configuration, tasks and the chats migrated from the cloud provider fall under `cleanupPeriodDays`. Without it, nothing substitutes for the earlier task retention control. Three other Claude Desktop cloud provider controls have no substitute at all: opting out of telemetry, the Code sessions egress list, and managed MCP servers that run locally.